# Questions and answers: handling many search results

This briefing covers the knowledge-synthesis skill in the enterprise-search plugin of Anthropic's knowledge-work-plugins GitHub repository. The skill tells Claude how to combine results from multiple company tools.

**What path do raw results follow?**
They pass through six steps on the way to a coherent answer with sources: 1. Deduplicate, 2. Cluster, 3. Rank, 4. Assess confidence, 5. Synthesize, 6. Format.

**How is a pile of results put in order?**
Claude first merges the same information from different sources (Deduplicate). Related results are then grouped by theme or topic (Cluster), and the clusters and items are ordered by relevance to the query (Rank).

**What does the user see when there are 15 or more results?**
The skill calls for a high-level synthesis with the option to drill down. It opens with an overall answer based on the most relevant results. Key findings follow, each in the form `- [Key finding 1] (supported by N sources)`. After the top sources comes the total result count across sources, and then the question "Want me to dig deeper into any specific aspect?"

**How much detail should a summary keep?**
It should preserve important nuance and caveats, and hold enough detail for the user to decide whether to dig deeper. When the result set was large, Claude is always to offer more.

**What if some results contradict others?**
Conflicts are always to be surfaced, never settled by silently picking one version. The skill's illustrative example lists a Jan 10 chat discussion suggesting GraphQL, Sarah's Jan 15 email confirming REST, and a design doc updated Jan 15 that reflects REST. It then says the most recent sources indicate REST was the final decision, while noting that the earlier chat explored GraphQL first.